Gardeners using a plant-care app can pin useful chat turns, so its TypeScript code declares an interface that inherits the Claude SDK's message shape and adds an identifier. The declaration stops compiling once `@anthropic-ai/sdk` is upgraded to v1, the release that uses API version `2026-10-21`.

`MessageParam` used to be a single interface. In v1 it is the union `UserMessageParam | AssistantMessageParam | SystemMessageParam`. An interface can't extend a union, and a class can't implement one. A type alias with an intersection keeps the extra field for every role:

```typescript
// Before
interface PinnedTurn extends Anthropic.MessageParam {
  id: string;
}

// After
type PinnedTurn = Anthropic.MessageParam & { id: string };
```

If the app pins only Claude's replies, the other fix is to name the type of that one role, `AssistantMessageParam`, in place of `MessageParam`.